Claude Duet does not necessarily show every user the same list of models in Settings. Anthropic's Claude changelog entry of December 21, 2026, which announced the choice of model and effort level, put it this way: "The models you see depend on your plan and your organization's settings." The plans with the option are Pro, Max, Ultra and, where the organization allows it, Team.